Oskar, a data analyst, taps Enter by reflex whenever a dialog appears. He wonders whether that habit could approve a deletion he never read, or whether two prompts at once could get mixed up.

The Blast Radius mod for Claude Code, which holds risky shell commands behind Proceed and Cancel buttons, leans toward refusing. When its pane opens, Cancel has the focus, so pressing Enter refuses the command rather than running it. To run it, Oskar has to choose Proceed, for example by pressing `1` or clicking the button.

Two fixes from an independent pre-release review point the same way. If an error happens while a command is being held, the command is refused. And when holds overlap, they are queued, so the buttons always answer the command that is shown.